After your process finishes a custom tool call for an agent in Claude Managed Agents, the reply has to say which request it answers. The value to use is the `id` of the `agent.custom_tool_use` event that asked for the call. The output travels beside it in `content`, for example `[{ type: 'text', text: JSON.stringify(result) }]` in TypeScript. On the `user.custom_tool_result` event, that `id` goes in the `custom_tool_use_id` field.

```ts
await client.beta.sessions.events.send(session.id, {
  events: [{
    type: 'user.custom_tool_result',
    custom_tool_use_id: event.id,
    content: [{ type: 'text', text: JSON.stringify(result) }],
  }],
})
```